A parent volunteer drafted a playground renovation proposal with Claude in her browser. She wants an uninformed reader's view of it, but the claude.ai web interface offers no sub-agents for Claude to run that test on its own.

The doc-coauthoring skill in Anthropic's anthropics/skills GitHub repository handles this with a manual version of Reader Testing, its stage for trying a document on a fresh Claude instance called Reader Claude. When sub-agents are not available, the user does the testing. Claude generates 5-10 questions that readers would realistically ask and provides these instructions:

1. Open a fresh Claude conversation at https://claude.ai.
2. Paste or share the document content. If using a shared doc platform with connectors enabled, provide the link.
3. Ask Reader Claude the generated questions.

The new conversation carries no context from the drafting session.